Scheduled runs of a Claude Managed Agents agent can be set up from Terraform even though the beta Anthropic provider never creates a session itself. A deployment starts sessions on its schedule, and its type is `anthropic_beta_deployment`. Without one, the application is what starts sessions. The supporting objects are declared in the same way: an environment as `anthropic_beta_environment`, a vault as `anthropic_beta_vault`, a credential in a vault as `anthropic_beta_vault_credential`, and a skill as `anthropic_skill`, which has no `beta` in its name.